**`lookup_order`: one `ToolParam`, both features**

`lookup_order` below is a Go `anthropic.ToolParam` that uses programmatic tool calling and input examples at once. `AllowedCallers` names code execution as a caller, and `InputExamples` supplies a sample argument matching the required `order_id`. Neither field is beta. On the Claude API request, `CodeExecutionTool20260120Param` must be declared alongside it in `Tools`.

```go
&anthropic.ToolParam{
    Name:           "lookup_order",
    Description:    anthropic.String("Look up an order by id. Returns it as JSON."),
    InputSchema:    anthropic.ToolInputSchemaParam{Properties: map[string]any{"order_id": map[string]any{"type": "string"}}, Required: []string{"order_id"}},
    AllowedCallers: []string{"code_execution_20260120"},
    InputExamples:  []map[string]any{{"order_id": "A-1001"}},
}
```